Filings, regulatory correspondence, public documents and counterparty communications that don't involve the client's counsel are examples of confidently non-privileged material. A timeline entry drawn from such material may be marked `priv: ok`, and only when no plausible privilege theory exists. The alternatives are `priv: flag` and `priv: review`, and the three states serve a rule against silently deciding that a subjective privilege test isn't met. Anthropic's litigation-legal plugin (anthropics/claude-for-legal) uses these flags in its `/chronology` skill solely under the B-mixed posture, chosen when documents are mixed or haven't yet been privilege-screened.